Who in the organization uses Claude, and is each person's access still current? IT and security teams can answer both questions with CloudEagle.ai, a Claude Compliance API integration that puts Claude under the same governance as their other SaaS and AI tools. Beyond activity data, it brings analytics on usage and spend, and it automates provisioning and deprovisioning. For Claude Enterprise, only the Primary Owner can enable the Compliance API that the integration relies on.